A procurement lead receives a request from the sales team for a tool that can produce presentation decks and product one-pagers. Before he starts looking at vendors, he wants to know whether something the company already has can do the job. The company has Claude Enterprise.

His first check should be Claude Design, the Anthropic product for building decks, one-pagers and prototypes. Anthropic's page for the webinar "Getting Started with Claude Design" states it in one sentence: "If you have Claude Enterprise, you already have Claude Design." The condition is having Claude Enterprise, and his company meets it. By Anthropic's account, then, the sales team's organization has Claude Design already. He can point the team to that on-demand webinar, which covers when to use the product and how to import the company's design system.